**Printing constraints in the `k12-lesson-differentiation` skill**

The `k12-lesson-differentiation` skill, in the GitHub repository anthropics/k12-teacher-skills, adapts an existing lesson into tiered versions. Its rendering file `claude-artifact.md` tells Claude how to lay out worksheets on a Design canvas, a set of US-Letter pages that the teacher edits in place in Claude and exports as a PDF to print.

The layout rules begin from a stated assumption: the pages will be printed in black and white and often photocopied. Color may appear, but nothing may depend on it. Every page's background must be plain white (#ffffff), and each page keeps a print margin.

Photocopying also shapes the typography. Titles and table headers are dark text and never white text on a filled bar, which photocopies as a black block. Body text is at least 12 point. A label on a writing space is set at the same size as the question it answers.

An answer space is defined as white space under its prompt with nothing drawn around it. The file rules out a border, "however faint", along with rounded corners and fill. The amount of room depends on grade: a 2nd grader's answer needs close to three inches, and a 10th grader's needs at least an inch and a half.

Drawings have their own requirements. A number line or other drawing keeps its end labels and marks inside its own box with room to spare, since whatever touches the edge is cut off. Cut-outs are drawn at true size. Claude is also told to put nothing on a page that only works on a screen.